Before recommending a development tool to her department, Ingrid, an engineering director, likes to know whether many people have actually picked it up. She is considering a plugin that takes a feature from studying the code through design to review, and she asks how widely it has been installed.

The Claude marketplace listing for the Feature Dev plugin showed 256,017 installs. The count appears on the plugin's page at claude.com/marketplace/plugins/feature-dev, beside a link to view the plugin source. It is the figure the page displayed at one point in time, so Ingrid should cite it that way. The same listing describes what those installs were for: a structured 7-phase workflow, started with `/feature-dev`, that uses three agents named code-explorer, code-architect and code-reviewer.